A public library wants patrons to ask a chatbot whether a study room is free. The booking database lives in the library's own system, and the developer wonders how Claude could ever reach it.

A user-defined (custom) tool is the fit. The developer writes the schema and the description, and the library's application performs every call:

```python
tools = [
    {
        "name": "check_room",
        "description": "Check whether a study room is free.",
        "input_schema": {
            "type": "object",
            "properties": {"room": {"type": "string"}},
            "required": ["room"],
        },
    }
]
```

This Python list is passed as `tools` to `client.messages.create`. When Claude wants the lookup, it responds with `stop_reason: "tool_use"` and a `tool_use` block holding the tool name and input. The application parses that block, queries the database, handles any error, and sends a `tool_result` block carrying the matching `tool_use_id` so that Claude can answer the patron.